Claude for Microsoft 365, Anthropic's product for using Claude in Excel, PowerPoint, Word, and Outlook, is described by Anthropic as making every edit reviewable. Anthropic names three forms this takes: tracked changes in Word, highlighted cells in Excel, and drafts that wait in Outlook. It also says that nothing goes out or gets saved until the user says so.